Two brothers each sell goods online. Tomas has a pottery shop on Wix, and Marek sells bike parts on a different platform altogether. Both wonder whether a bulk cleanup of their listings can work on their stores.

It can, by different routes. The catalog refresh in the `seo-ai-visibility` skill of Anthropic's Small Business plugin treats Shopify and Wix as its connected paths. Wix exposes a full read/write site API, so a bulk catalog and site refresh applies directly to Tomas's store just as it would on Shopify. The scoring, the ordering by revenue and the batch approval gates are identical on both platforms.

Marek has neither connection, so the skill works from a product CSV export. Claude scores and rewrites his products in the same way and hands back a corrected CSV, which Marek then imports himself.